**Picking web tool versions for a research assistant**

A research assistant that searches the web and fetches pages gets different Claude tools depending on where it runs. Amazon Bedrock gives it neither ability. Vertex AI allows searching but not fetching, and offers no `_20260209` dynamic filtering, so the version to request is `web_search_20250305`. Microsoft Foundry supports both tools at general availability, yet a Hosted on Azure deployment accepts only the basic pair, `web_search_20250305` and `web_fetch_20250910`. On the Claude API and Claude Platform on AWS, web search and web fetch are both generally available.